A film production house wants Claude spend split by production. The developer wiring this up plans to copy each production's free-text description from the scheduling database into a label on its claude.ai project, and assumes that only administrators will ever read those labels.

Project tags are the right tool for the split, but the assumption is wrong. A project tag is a label on a claude.ai project in a Claude Enterprise organization. It consists of a tag key, the category such as `cost_code`, and a value, such as `CC-4410`. Everyone in the organization can see both the names of the tag keys and their values, so sensitive information should stay out of them. A short code serves the report, and the descriptions can remain in the scheduling database. The Admin API that sets project tags is in beta for eligible Claude Enterprise organizations.